# Acceptance criteria: a Claude Sonnet 5.5 coding agent before release

These criteria cover the harness, which executes tool calls, and the system prompt, which carries the suggested verification paragraph for Claude Sonnet 5.5.

## Tool calls

Claude Sonnet 5.5 occasionally makes near-miss calls, so the harness must survive them.

1. **Given** a declared tool `Bash`, **when** the model calls `bash` and no other tool matches, **then** the harness runs `Bash` without aborting.
2. **Given** a known parameter sent under a slightly different name, **then** the harness either accepts it because the match is unambiguous, or returns a `tool_result` with `is_error: true` that states the exact expected name.
3. **Given** such an error result, **then** the loop continues, because the model usually fixes the call on the following turn.

## Verification

These apply to code that can be run, built or type-checked.

4. **Given** a change reported as done, **then** the transcript shows the project's tests, type-checker or build, or the changed command itself, exercising the change.
5. **Given** only a syntax check, or a check command that failed to start, **then** the change counts as unverified.
6. **Given** a Node project that lacks only its declared dependencies, **then** the model installs them with the project's package manager and lockfile, such as `npm install`. The Python equivalent is `pip install -r requirements.txt`.
7. **Given** any install step, **then** it uses neither sudo nor the system package manager.
8. **Given** an instruction not to install dependencies, **then** the model doesn't install them.
9. **Given** an environment where no real check can run, **then** the model states which check it did not run and why, and it doesn't report the change as done.